`coworkEgressAllowedHosts` is a key for a Claude apps gateway policy's `desktop` block, and it requires Claude Code v2.1.232 or later on the gateway server. When set, its value replaces the egress allowlist that the gateway would otherwise derive for Claude Desktop from `sandbox.network.allowedDomains`. Watch for wildcards: if the allowlist the gateway serves includes `*` and the gateway doesn't also serve Claude Desktop's `allowedWorkspaceFolders`, Claude Desktop doesn't turn on the Bash sandbox in the Code tab.